After the budget for testing a Claude-powered restaurant review responder was approved, a colleague added 90 reviews in Spanish and raised the repeats per review from two to four. The project wiki still shows the old dollar figure.

An eval cost estimate holds only for the case count and rep count in its formula, where a rep is one repeat run of a case:

```
Full run = N cases × R reps × $C per case
```

The approved N and R are what gets run. Since both changed here, the developer recomputes the estimate and presents it again for approval before starting; a change to either one alone would require the same. Once the full run completes, the projected cost is replaced with the measured one everywhere it was written down, including the wiki page.